**An MCP tool returned a link, and the agent cannot open it**

Picture a Claude Managed Agents session in which an MCP tool hands back a record containing a web address, and the agent tries to fetch it. If the address shows up nowhere else in the session, the attempt fails. Since October 7, 2026, tool output from MCP tools, `read` or `bash` has not made a URL eligible for `web_fetch`. A URL found only in an attached document, the system prompt, or text that Claude itself wrote is treated the same way. In all of these cases the agent gets the error result `url_not_in_prior_context`.